# Timeline: one attestation under a comment-related refusal

This illustrative timeline follows an attestation, a value that a member saves on a control on the Security posture page in claude.ai. It carries a comment and an end date of June 30.

**June 10.** A member tries to renew the attestation with its current value, and the page refuses with a message about the comment. The block is deliberate: the member cannot see the comment, and a save might delete it. Other causes can also make the page refuse a save, but they come with other messages and are outside this timeline.

**Rule in force from June 10.** Picking a different value would have made no difference, because a same-value renewal and a change of value meet the same refusal. The attestation is exactly as it was on June 9, and its end date is still June 30.

**June 12.** A colleague searches the Activity Feed for the failed attempt and finds nothing, since a save refused over a hidden or unloaded comment creates no activity. A clear would have appeared there, though its activity would not reveal that a comment was deleted.

**June 13 to 29.** The organization waits for an answer from its Anthropic account team. The wait does not suspend the end date.

**June 30.** The end date arrives and the attestation ends. Nothing stored is lost at this point, because Anthropic goes on keeping the attestation together with its comment.

**July 1.** The refusal remains. Passing the end date ends the attestation and does not lift the block on saving it.